**Keeping Claude Code's project memory compact**

To end up with a short memory file that holds only what Claude Code really needs, first find out where Claude keeps requiring course-correction. You see those spots by working on the project for a while with no memory file at all. For this reason, the Claude Code 101 course on Claude Academy advises starting a project with no CLAUDE.md and adding the file later.